Pasting a fresh block at the bottom of a file is quicker than scrolling for the existing one. A developer at a pet-insurance quoting site did exactly that when adding a mail option to her self-hosted Claude Managed Agents server, so the settings file now has one `mail` section near the top and another at the end. The server log shows a message containing `a key is written twice`.

The cause is two sections that share a name in the settings file. The fix is to merge them into one: she moves the new option into the original `mail` section, picks a single value wherever both blocks set the same thing, and deletes the leftover block. She then restarts the server, as after any settings fix.